A physiotherapist knows exactly what is wrong with the way her clinic books appointments. She never studied computer science and has no programmers to call on, so she doubted that a developer event had anything for her.

Anthropic addressed that doubt in its billing for the Builder stage at Code with Claude: Extended Tokyo, scheduled for 11 June 2026. The company's framing was: "You don't need a CS degree or an engineering team to ship real software anymore. You need a problem you understand and the will to solve it." CS stands for computer science. The track was billed as showing working demos, real code, and the techniques behind each. One listed session was "What happens when domain experts can finally build," by Jason Tangen of the University of Queensland.